A model-generated explanation of a command was available in Claude Code through v2.1.256 by pressing `Ctrl+E` on a Bash or PowerShell permission prompt. The shortcut was on by default, and users could switch it off with a Boolean global config key set to `false`. Version 2.1.257 removed both the explanation and that key, `permissionExplainerEnabled`, so on current versions the key has no effect whatever value it holds.